# Worked example: reversing a denied connector request

A Claude Enterprise organization once denied a directory connector and now wants it. The administrator uses Approve Connector Request from the Claude Admin API's Connectors API, a beta that Claude Console organizations and organizations with HIPAA readiness enabled cannot use. The object being tracked is a `BetaConnectorRequest` (`type: "connector_request"`), which bundles current members' requests for the connector and, having no ID of its own, is addressed by `directory_connector.id`.

**Starting point.** `status` is `denied`, `connector_id` is null because the organization has no Connector for the listing, and `blocked` is true because a Connector Request Block keeps members from asking.

**First attempt.** The approve call returns `400` with `connector_request_denied`. The endpoint accepts only `pending` or `approved` requests, and enabling a connector that nobody is waiting for would leave the status `denied`. The choices are to enable it in claude.ai's settings, or to remove the block and approve after a new ask.

**Second attempt.** The administrator deletes the block and a member asks again. Someone is now waiting, so `status` reads `pending`. The call succeeds, `status` becomes `approved`, and `connector_id` holds an ID prefixed `mcpsrv_`.

**An accidental repeat.** With the request `approved` and the Connector present, calling again enables nothing. It would only remove a block, if one existed.

**A later removal.** The organization removes the Connector, and `connector_id` returns to null. `status` still reads `approved`, because it reports the most recent decision on the requests, whether made through the API or in claude.ai, and not whether the connector is enabled.